# Tracing one authenticated request out of a Managed Agents sandbox

Follow a single call from an agent on Claude Managed Agents (beta, header `managed-agents-2026-04-01`) to an inventory service at `stock.example.com`. The agent runs in a cloud environment, because environment variable credentials are not available with self-hosted sandboxes.

**Stage 1: the session starts.** The inventory key is stored in a vault as an environment variable credential, which is where every secret belongs. It appears in no system prompt, agent definition, or message. The application makes the vault usable by passing its ID in `vault_ids` when it creates the session or deployment. The field is `vaultIds` in Java, `vaultIDs` in PHP, `VaultIds` in C#, and `VaultIDs` in Go.

**Stage 2: code builds the request.** A script in the sandbox reads the credential and gets a placeholder. It puts that placeholder in a request header.

**Stage 3: two host lists apply.** The environment must let the sandbox reach `stock.example.com`, and the credential's `networking` must allow the same host. Naming the host only on the credential does not open it.

**Stage 4: substitution.** Managed Agents replaces the placeholder with the real key in the outgoing HTTPS request. The credential's `injection_location` decides where the replacement can happen:

```json
{"header": true, "body": false}
```

Both fields are written out because a create request that omits the object enables headers and bodies alike, and an update changes only the fields it sends. If the inventory service expected its key in the body, it would receive the placeholder and reject the call, so confirm that the service reads a header before choosing this value.

**Stage 5: the response returns.** Responses reach the sandbox unredacted. An endpoint that echoes request headers would hand the real key back to the sandbox.